A freelance data analyst joins a client's team and adds her favorite database connector to the list of permitted servers in her personal Claude Code settings. Running `claude mcp add` still fails with `Cannot add MCP server "<name>": not allowed by enterprise policy`.

Claude Code settings are arranged in a hierarchy, and managed settings, the ones an administrator delivers, take precedence. Her client's administrator set an `allowedMcpServers` allowlist of MCP servers (the connections from Claude Code to outside tools) and turned on `allowManagedMcpServersOnly: true`, which makes the managed allowlist the only one that applies. Her own entry therefore does nothing, and she needs the administrator to add the server to the managed list.

Without `allowManagedMcpServersOnly`, the allowlist is soft and users can broaden it themselves. That key works only in managed settings sources. Even with it on, she can still block servers through `deniedMcpServers` entries in her user settings.